Priya, a data analyst at a community radio station, has written a description of the fields she wants for each listener email. What she lacks is the one call that sends the email and those fields to Claude together. In the Anthropic Python SDK, that call is `client.messages.create`, with her field description passed as a custom tool for Claude's tool use feature.

The sentiment and classification examples in the Claude Cookbook's JSON extraction recipe (April 3, 2024) both use the same four arguments: the model `claude-haiku-5-5`, `max_tokens=4096`, the `tools` list, and one user message holding the prompt.

```python
from anthropic import Anthropic

client = Anthropic()
MODEL_NAME = "claude-haiku-5-5"

response = client.messages.create(
    model=MODEL_NAME, max_tokens=4096, tools=tools, messages=[{"role": "user", "content": query}]
)
```

In this call, `tools` is the list containing her tool definition with its `input_schema`, and `query` is the string with the email text and the instruction to use the tool.